# Incident review: three surprises in one fallback rollout

**Goal.** The team wanted requests to `claude-opus-5-5` that a safety classifier refused to be retried on a different model by the Claude API itself. That is server-side fallback, a beta on the Claude API and on Claude Models on Google Cloud (Anthropic managed).

**Monday: refusals still reached users.** The deploy added the beta header value `server-side-fallback-2026-07-01` and nothing else. A beta header on its own has no effect here, since a request with no `fallbacks` field never falls back. The fix added the field (other request fields omitted):

```json
{
  "model": "claude-opus-5-5",
  "fallbacks": "default"
}
```

The team also noted that only classifier refusals count as a trigger, so other failures were removed from the "missed fallback" alert.

**Tuesday: 400 errors.** A second service sent the same body with `server-side-fallback-2026-06-01`. That older beta accepts a list of models but returns a 400 error for `"default"`. Moving the service to the `2026-07-01` beta ended the errors.

**Wednesday: an unfamiliar model in the logs.** An engineer saw answers from a model that appeared nowhere in the codebase. Under `"default"`, the refusal's category selects the model, and Anthropic sets that routing and can change it. A team that needs to choose the models names them in a list of one to three entries, each taken from the requested model's permitted fallback models.

**Follow-up.** The three days match the three recognized troubleshooting cases for this feature: no fallback, errors on the `fallbacks` field, and a response from an unexpected model. The on-call notes now use those headings.